A law school's associate dean, hearing that the criminal defense clinic will adopt a new tool, asks the supervising professor a simple question: what records does it actually keep?

The professor can answer from the orientation that the `cold-start-interview` skill has Claude give during setup of Anthropic's legal-clinic plugin, part of the claude-for-legal GitHub repository. The plugin maintains three things. The first is a clinic profile, holding the practice areas, the supervision model and the house templates. The second is a set of per-case files covering intake, deadlines, a comms log and handoff memos. The third is a supervisor review queue.

Claude covers this list once the supervising attorney has chosen quick or full setup. The setup itself writes the clinic's practice areas, jurisdiction and supervision model into a plain-text file that every skill reads, as does each student's `/ramp` onboarding.